Code that signs Claude Platform on AWS requests with SigV4 (AWS Signature Version 4) can obtain credentials in several ways, provided the SDK supports the method. GitHub Actions and IRSA use web identity through `AWS_WEB_IDENTITY_TOKEN_FILE` and `AWS_ROLE_ARN`. ECS offers container credentials, and EC2 offers its instance metadata service (IMDS). Other options are `~/.aws/credentials`, `~/.aws/config` (SSO and `credential_process` included), and the variables `AWS_ACCESS_KEY_ID`, `AWS_SECRET_ACCESS_KEY` and `AWS_SESSION_TOKEN`. This command verifies the result:

```bash
aws sts get-caller-identity
```

All of these sources belong to the AWS default credential provider chain.